**Do any Claude subscriptions come with API credits?**

*I was told no Claude plan gives you anything for the API and that you always top up out of pocket. We're on Team. Still true?*

Not for your plan. Three Claude plans include monthly API credits: Max, Ultra, and Team. You do have to claim them, which you do by linking a Claude Console organization to the plan.

What you heard has some basis, because use of the Anthropic API is billed separately from a Claude plan, and the Console can ask a paying subscriber to add credit. After linking, the Billing page in the Claude Console is the place to check your credit.